**`TUNNEL_ID` in the MCP tunnel setup component**

`TUNNEL_ID` is the environment variable that tells the setup component for Claude Platform MCP tunnels (research preview) which tunnel to use. It applies to programmatic access, where the setup component authenticates through Workload Identity Federation. Left unset, it causes the setup component to create a tunnel. Set to a `tnl_...` value, it attaches the deployment to an existing tunnel made in the Claude Console.

```bash
export TUNNEL_ID=tnl_...   # set to attach to an existing tunnel
```

Manual provisioning, which has no setup service, always begins with a Console-created tunnel.